**`auto` with no determination pauses like `always_ask`**

`auto` and `always_ask` are the two permission settings under which a tool call can pause for confirmation in a Claude Managed Agents (beta) session with dynamic workflow runs. `always_ask` pauses the call, and `auto` does so when it makes no determination. A loop that follows runs and responds only to custom tool calls whose `evaluated_permission` is `allow` never answers the paused call, which then waits indefinitely.